**Q: We have a new approver. I believe I can just edit the ip-legal profile by hand instead of repeating the interview. Correct?**

Correct. The practice profile in Anthropic's ip-legal plugin (claude-for-legal repository) is a plain text file at `~/.claude/plugins/config/claude-for-legal/ip-legal/CLAUDE.md`, and direct editing suits quick changes such as a new approver. Two commands cover the other cases:

```
/ip-legal:cold-start-interview --redo
/ip-legal:cold-start-interview --check-integrations
```

The first runs a full re-interview, and the second re-checks what is connected. According to the `cold-start-interview` skill, the sections most often adjusted after setup are enforcement posture, jurisdiction footprint and watched marks.